# Questions and answers on reading the Claude Cookbooks latency results

These questions concern the data files behind the latency optimization notebook in Claude Cookbooks.

**Why does `cluster` sometimes match `task`?**
In `sweep.jsonl` and `baseline.jsonl`, `cluster` names the group of tasks that are redrawn together. An independent task uses its own id there. The neighboring fields are `task` for the id, `type` for the job and `level` for the level.

**Where does the 0.13 seconds come from?**
It is a fixed amount added per call to stand for the network. In those two files, `secs` and `call_secs` are the service's own timing of each request, minus a step that only the test harness adds, plus that 0.13 seconds.

**Is `call_first_token_secs` the moment something readable arrives?**
Not when the call thinks before it writes. The field is the service's time to its first generated token, thinking included, plus the same 0.13 seconds. A call that thinks first produces a thinking token first, and the client has nothing to read yet. To estimate a task's first visible token, the notebook adds the first call's thinking at that call's own output rate.

**Why can a line in `race.jsonl` show more than 60 seconds?**
That run had no time limit, and the file preserves attempts as they ran. Forty-nine of them, all on Haiku 5.5 at `high` effort, passed the notebook's 60-second `TIME_LIMIT`. Reading the file with `stop=TIME_LIMIT`, the notebook scores each as wrong, because its `run_task()` would have stopped it at 60 seconds with nothing recorded.